A Claude response that carries both `request-id` and an AWS request ID in `x-amzn-requestid` matches the behavior of the Anthropic-operated offering on AWS. That offering supports Messages and Token Counting requests up to 32 MB (consult its documentation for the current figure), and it is one of the platforms where Claude Managed Agents is available. Its name is Claude Platform on AWS, which is separate from the partner-operated Amazon Bedrock.